Students who want to lead AI initiatives at their own schools with backing from Anthropic are the audience for a program that Anthropic describes as "supporting student builders." The initiatives are driven by the students themselves. Anthropic is the organization in charge, while programmatic support comes from an outside agency. The program's name is Claude Campus Ambassadors.